The Clinical Trial Protocol Draft Generation demo skill for Claude is designed for regulatory affairs professionals who work at pharmaceutical and medical device companies. It serves those who need to draft clinical trial protocols and determine their regulatory pathway without writing code from scratch. As a sample skill, it gives these professionals a starting point that they customize for their own use cases.